List prices at the time of measurement underlie the cost and score figures Anthropic reports for Claude optimization levers, and those figures will drift as models and prices change. Three properties of a workload move them too: its escalation rate, how cleanly its tasks split into parts, and the length of its transcripts. The numbers may therefore not carry over to a given application, which is why developers should measure on their own workload.